**Areta's tools**

Areta is a Claude marketplace plugin that, by its listing's description, turns conversations captured with a user's wearable into memories the user can return to and build on. It provides five tools for Claude:

- `fetch_transcript`
- `get_live_context`
- `list_memory`
- `search_memory`
- `read_memory_notes`

Three of the five tool names contain the word "memory".